**Q: What metadata sits at the top of a working chronology from the litigation-legal plugin?**

The chronology skill in Anthropic's claude-for-legal litigation-legal plugin uses this header in its working chronology template:

```markdown
**Matter:** [slug]
**Mode:** matter | documents
**Built:** [YYYY-MM-DD]
**Sources:** [N] documents across [source types]
**Entries:** [N] ([N] 🔴 / [N] 🟡 / [N] ⚪)
**Pivot fact:** [one sentence]
**Privilege posture:** A-cleared | B-mixed | C-aborted
**Flagged entries:** [N] 🔒 *(only present when posture == B-mixed)*
```

It records the matter slug, the mode, the build date and how many documents were used. Entries are counted by significance tag (Key, Relevant, Background), and the pivot fact is stated in one sentence. The privilege posture is A-cleared, B-mixed or C-aborted, and the count of 🔒 flagged entries appears only under B-mixed.